Text that a model already generated in a turn can show up on a later bill as input. This happens with the Claude API's beta Resumable Messages feature: on a request that resumes the turn, whatever earlier output the model sees is charged as input. The block that was left incomplete is part of this, and its tokens are included in the `input_tokens` count.